Zaps are Zapier's automations. The listing for the Zapier connector in the Claude marketplace says that a Zap starts in one of three ways: from an event trigger, on a schedule, or from a webhook. It also states that Zaps keep running after the chat with Claude ends, so they differ from the one-off actions that a user takes from chat.